**Q: Writing the client side for Claude Managed Agents. What comes back over the wire after I send a message, one big JSON reply?**

You get a stream. Communication in Claude Managed Agents (beta) is built on events, which are the messages exchanged between your application and the agent. User turns are events, and so are tool results and status updates.

The flow has two directions. Your application sends each user message to the session (the running agent instance) as an event. Claude then runs tools autonomously and streams results back through server-sent events (SSE). The client therefore needs to read an SSE stream and handle events as they arrive. The Managed Agents service also keeps the event history, which you can fetch in full.